**Q: I've always put everything in the system prompt. In Anthropic's Python Acme Insurance support bot, the `IDENTITY` persona isn't joined with the other instructions. Is that an oversight?**

No. `IDENTITY` is the role prompt ("You are Eva, a friendly and knowledgeable AI assistant for Acme Insurance Company..."), and it is written separately as the system prompt. The joined string holds everything else:

```python
TASK_SPECIFIC_INSTRUCTIONS = " ".join(
    [
        STATIC_GREETINGS_AND_GENERAL,
        STATIC_CAR_INSURANCE,
        STATIC_ELECTRIC_CAR_INSURANCE,
        EXAMPLES,
        ADDITIONAL_GUARDRAILS,
    ]
)
```

Anthropic's guidance for this Claude API example, which runs on Claude Opus 5.6 (`claude-opus-5-6`), is that Claude works best when most prompt content sits in the first `User` turn. Role prompting is the sole exception. So keep the persona in the system prompt, and move company details, sample chats and guardrails to that first user message.